**Q: PDF Viewer demo connector in the Claude marketplace: just the one tool?**

Yes, the listing shows a single tool, and its name is `display_pdf`. That name is the only entry under the Tools heading on the PDF Viewer page in the Claude marketplace on claude.com. PDF Viewer itself is described there as a demo interactive viewer for PDF files. The connector comes with a restriction: for security reasons, it renders PDFs only from a limited set of allowed URLs, with arxiv.org named as an example.